# Anatomy of the Kubernetes Deployment for Claude Code's self-hosted Agent Proxy

The self-hosted Agent Proxy sits between Claude Code's self-hosted runners and Anthropic. It keeps their Anthropic tokens in memory and adds them to requests on some API routes, model calls included. The example Kubernetes Deployment for it lives in the `agent-proxy` namespace and runs an image that contains Claude Code v2.1.352 or later.

**Placement.** One replica runs with the `Recreate` strategy and `terminationGracePeriodSeconds: 30`. The image is pinned by digest, as `<your-registry>/agent-proxy@sha256:<digest>`. A `nodeSelector` and a toleration with the `NoSchedule` effect put the pod on a node pool that runs only the proxy.

**Privileges.** The pod runs as non-root, with 10001 as its user, group and `fsGroup`, under the `RuntimeDefault` seccomp profile. The container drops all capabilities and cannot escalate privileges. Both `automountServiceAccountToken` and `enableServiceLinks` are `false`.

**Files.** Three Secrets arrive through two read-only volumes, each with `defaultMode: 0440`. The `agent-proxy-key` Secret, which holds the Agent Proxy key, mounts at `/etc/agent-proxy-key`. A projected volume merges `agent-proxy-ca` (the interception certificate authority) with `agent-proxy-tls` (the listener certificate and its private key) at `/etc/agent-proxy-tls`.

**Settings.** Six environment variables name those files and the two listen addresses:

```yaml
env:
  - name: SELF_HOSTED_AGENT_PROXY_KEY_FILE
    value: /etc/agent-proxy-key/agent-proxy-key
  - name: SELF_HOSTED_AGENT_PROXY_CA_FILE
    value: /etc/agent-proxy-tls/interception-ca.pem
  - name: SELF_HOSTED_AGENT_PROXY_TLS_CERT_FILE
    value: /etc/agent-proxy-tls/tls.crt
  - name: SELF_HOSTED_AGENT_PROXY_TLS_KEY_FILE
    value: /etc/agent-proxy-tls/tls.key
  - name: SELF_HOSTED_AGENT_PROXY_LISTEN_ADDR
    value: ":8443"
  - name: SELF_HOSTED_AGENT_PROXY_HEALTH_ADDR
    value: ":8081"
```

Runners connect to the listener on port 8443. The health listener on port 8081 serves probes and monitoring.